An hour before a class demo, Luis finds that his student project's login form rejects valid input. He needs to try a fix, see the result, and try again, and he wants to catch a bad idea in its first minute.

A local Claude Code session is the right tool when results are needed quickly and iteration is rapid. Local sessions run on his own machine in Claude Desktop, the terminal, or an IDE, and they provide lower latency than a cloud session, which runs Claude Code on cloud infrastructure. Working locally, Luis can watch Claude work in real time. If Claude heads toward the wrong file or something goes wrong early in the process, he can stop it or redirect it on the spot. He should start Claude Code locally in the project, describe the symptom, and follow along as it makes changes.